An analytics team runs its reporting agent's tool calls on a self-hosted worker in AWS. Someone suggests handing the agent a Claude API access token so that its scripts can summarise tables directly. A person is still meant to confirm every call that overwrites a report.

For Claude Managed Agents sessions with async tools, that plan undermines the confirmation step. The agent starts scripts that make tool calls, and a script with a Developer API key or a Claude API access token can confirm its own call. Don't give the agent either credential.

The worker needs attention too. A self-hosted worker's AWS or Google Cloud credentials let a script confirm its own call in the same way. Run tool calls where they can't reach those credentials, and where they can't reach the cloud metadata server either.